**Q: A teammate wants `"drop_block"` permanently on in our Claude Fable 5.2 config so we never see those 400s again. Good idea?**

Not as a permanent setting. On Claude Fable 5.2, `thinking.block_binding.prefix_mismatch_behavior` decides what happens when a prefix check fails, meaning thinking blocks were sent back after `system`, `tools` or earlier messages changed. The default is `"error"`, which returns a 400. Keep that default in production if a mismatch can only mean a bug in your code.

With `"drop_block"`, which needs the `thinking-binding-controls-2026-08-01` beta header, the API drops the affected blocks and the model continues without that reasoning. Dropping blocks can raise output tokens, so use it as a stopgap while you fix the edit.